**Does Anthropic go looking for personal data to train Claude?**

*A friend told me AI companies hunt down people's personal info on purpose because it makes the models smarter. I've been using Claude for a few weeks and now I'm wondering whether Anthropic does that too.*

Anthropic states that it does not actively set out to use personal data when training its models. Some still gets in by accident of the material: a large share of what is on the Internet is about people, so Claude's training data may incidentally include personal data. Where that happens, Anthropic limits the purpose. It uses the personal data in its training set only to help its models learn about language and how to understand and respond to it.